**I'm fairly new to the organization side of the Claude API. We've got a telemetry destination, and I'd like my Go program to find out which workspaces belong to it. Where do I look?**

Look one level down, at the `Workspaces` sub-resource of telemetry destinations. In Anthropic's Go SDK (anthropic-sdk-go), `client.Organization.TelemetryDestinations.Workspaces.List` takes a context, the destination ID, and an `anthropic.OrganizationTelemetryDestinationWorkspaceListParams` query. It calls GET /v1/organizations/telemetry_destinations/{destination_id}/workspaces.

```go
// query is an anthropic.OrganizationTelemetryDestinationWorkspaceListParams
page, err := client.Organization.TelemetryDestinations.Workspaces.List(ctx, destinationID, query)
```

What comes back is a `*pagination.PageCursor[anthropic.TelemetryDestinationWorkspace]` plus an error. The items are therefore of type `anthropic.TelemetryDestinationWorkspace`, and the string you pass in identifies the destination rather than any workspace.